**A colleague told me Code w/ Claude in Tokyo was basically a Japanese-language conference, so English speakers would have been lost. Is that right?**

No, your colleague has it the wrong way round. English was the primary language for sessions at Code w/ Claude 2026 Tokyo. Some sessions were presented in Japanese, and the agenda marked them. Examples include "How to integrate Claude into your daily life" by Yuta Hayashi of Determinant, Inc., and "Code less, query more with sub-agents and data" by Kenta Yamamoto of primeNumber Inc. Live simultaneous interpretation was offered in both directions throughout the event, covering English to Japanese as well as Japanese to English. Office hours were held in English.